A code and a gist of ten words or fewer are all that a standard receives when a lesson document mentions it for prerequisite grounding or for forward connections. The complete wording appears one time only, as a verbatim quotation, and re-pasting full standard text anywhere else is ruled out. Anthropic's `k12-lesson-plan-creation` skill lists this limit with the brevity rules of its output contract, the file `references/output.md` in anthropics/k12-teacher-skills.